**Briefing: the Hermoso plugin for Claude**

Hermoso is a plugin listed in the Claude plugin marketplace, at claude.com/marketplace/plugins/hermoso. Its listing describes a way to handle advertising and marketing work from Claude, and every capability below is the listing's own claim.

**Packaging.** The listing says that the plugin holds "Seven Hermoso connections in one plugin." Among the seven are Ad Research, Ads Reporting, Ads Manager, Social Scheduler and Creator Campaigns.

**Paid advertising.** Three kinds of ad work are described. A user can research the ads that are already working in any market. The same user can report on their own ad accounts and on their own website analytics. Campaigns can also be built and managed from Claude, and the listing names three platforms for this work: Meta, Google Ads and TikTok.

**Posts and creators.** The listing also states that a user can publish their own posts, schedule them, and run creator campaigns, again from Claude.

**A distinction in the wording.** Ad research is the task that looks outward, since it covers ads in "any market." Reporting, campaign management and posting are each described with the words "your own," so they refer to the accounts, campaigns and posts of the person using the plugin.